Sofia teaches an evening workshop on automation and pays for the demo API usage out of a small budget. She is considering the Claude Cookbook scheduled repository reviewer, a Python notebook built on the Claude Agent SDK, and needs a rough price before she commits.

A full pass of the notebook's live runs typically costs about a dime in API usage. Runs of the companion script, `scheduled_review.py`, cost a similar amount. That figure is a typical one for the recipe's own runs, so Sofia treats it as an estimate and not a guarantee.

She does not have to track spending by hand, because each run prints its own cost in its summary line. During the workshop she can point to that line after every review and show the class what the run actually cost.